An agent can make authenticated requests without ever seeing the API key it uses. Its sandbox contains a placeholder, and the genuine value is added at the network boundary, solely for requests heading to allowed domains. Anthropic built this design into environment variables stored in vaults for Claude Managed Agents.